A fitness-coaching platform has an identifier from Claude Platform that it wants attached to each request it makes for a given user. The developer, working against Amazon Bedrock's `bedrock-runtime` endpoint, has drafted a wrapper that adds the identifier as an HTTP header.

The feature involved is user profiles, and the identifier is a user profile ID. Claude on `bedrock-runtime` supports user profiles, but the wrapper puts the ID in the wrong place. On this endpoint the ID is sent in the request body, not in a header. Support also depends on the model: it covers only models that accept a user profile ID.

So the developer has two steps. Check that the chosen Claude model accepts a user profile ID, then move the ID out of the header and into the body.